An agent built on Claude reorganizes photo folders, and each eval case assumes a clean workspace. Late in the tuning, traces mention folders that belong to other cases. The developer changed only the prompt, but the harness was reinstalled from its latest release between rounds.

A serving platform or harness can change its execution semantics partway through a run: whether environments are reused, how work is batched, what the defaults are. Once that happens, rounds stop being comparable. Eval hill-climbing (`/claude-api hillclimb`) guards against it in two ways. The runner and its dependencies are pinned for the whole loop. And the semantics that the eval depends on are verified from run artifacts instead of being assumed. For the photo agent, that means checking the artifacts to confirm one environment per case.